**Three remedies for `credential_host_restricted` on a domain entry**

`credential_host_restricted`, returned by the Claude Tag API after you try to allow a host in a Bundle's domain entry, means that a block entry the API can't change covers the host. Domain entries allow or block hosts. The remedies are these:

- Remove the blocked host from the request.
- Change the block entry in claude.ai.
- Ask your Anthropic account team if claude.ai doesn't list the block entry.

The error has status `400`. The Claude Tag API is a beta for Claude Enterprise organizations only.